Reading one CMEK external key config from a shell takes two values when the request goes to the Claude API at `api.anthropic.com`: the config's ID and an API key. With those stored in `EXTERNAL_KEY_ID` and `ANTHROPIC_API_KEY`, this request fetches the config:

```bash
curl https://api.anthropic.com/v1/organizations/external_keys/$EXTERNAL_KEY_ID \
    -H 'anthropic-version: 2026-10-21' \
    -H "Authorization: Bearer $ANTHROPIC_API_KEY"
```

The key travels as `Authorization: Bearer`, and the version header carries `2026-10-21`. The endpoint being called is Get External Key.